**Q: On a preserved-thinking 400 from the Claude API, my retry handler removes the thinking blocks and resends. The retry works, then the next turn 400s again. Every time. Why?**

Your strip is not recorded, so the next turn sends the refused blocks again. The 400 comes from the prefix check, which finds that the conversation before a replayed `thinking` block has changed. Removing blocks from only the retried request leaves them to come back on the following turn, where they fail the same way, and this repeats for the rest of the conversation. Make the strip deterministic and record it, so that every later request in that conversation leaves out the same blocks.